A research software engineer has a background script that Claude Code runs when Claude finishes a turn. Some days the terminal says `Stop hook reported a problem`, and on others it says `Stop hook failed`. He wants to know what separates the two.

The script is an async hook, a command hook with `"async": true`. When one exits with a non-zero code, Claude Code shows a notice and a line of its stderr in the terminal on the next turn. The wording depends on the code:

* Exit code 2 without `asyncRewake` produces a notice such as `Stop hook reported a problem`. On some events, such as `PreToolUse`, `PostToolUse`, and `Stop`, Claude Code also sends the stderr to Claude.
* Any other non-zero code produces a notice such as `Stop hook failed`.

To have Claude read the error from his `Stop` hook, he exits with code 2.